The Claude Security plugin for Claude Code is a separate feature built on the same technology as Claude Security, Anthropic's codebase vulnerability scanner that is in beta on Enterprise plans. It serves three groups: users who want to integrate the scanner directly into their workflows without relying on Anthropic's hosted agent infrastructure, users with Zero Data Retention (ZDR) requirements, and users who need model access through a third-party provider.